A "Cancel" button is the last missing piece of a grant-writing tool for nonprofits. Each draft is produced by an agent that may run for a long time. The developer's first idea is for the button to strip the Google Cloud role from the identity that launched the run.

On Claude Models on Google Cloud (Anthropic managed), the Anthropic-operated Claude API reached through a Google Cloud project, that approach fails. A Managed Agents session has its access checked at creation and not while it runs, so revoking the creator's access doesn't stop it. The button should work in this order:

1. Send the running session a `user.interrupt` event by itself, with no other events alongside it.
2. Wait until the session is `idle`.
3. Archive or delete the session if it is no longer needed.